`chatSessionRetentionDays` and `coworkSessionRetentionDays`, the Claude Desktop keys for Chat and Cowork session retention, changed what counts as activity in v6.28899.2 (2026-11-19). Turning a connector or tool on or off, renaming, pinning and moving to a project stopped counting. Soon after updating, the app can permanently delete sessions that had been kept that way. To keep them, administrators had to set all three retention periods to 3650 days before updating, in the configuration that sets those periods.